**My session list shows the most recent ones at the top, but I'd like to process them from the oldest forward. Is there a sort option?**

There is: the `order` query parameter. List Sessions (`GET /v1/sessions`) in the Managed Agents beta of the Claude API sorts results by `created_at`, the session's creation time, and `order` picks the direction. It takes `asc` or `desc`, and the default is `desc`, which explains why you see the newest sessions first. Pass `asc` to start with the oldest:

```bash
curl "https://api.anthropic.com/v1/sessions?order=asc" \
    -H 'anthropic-version: 2026-10-21' \
    -H 'anthropic-beta: managed-agents-2026-04-01' \
    -H "Authorization: Bearer $ANTHROPIC_API_KEY"
```

The `order` parameter controls direction only; the ordering field is `created_at`.